A window title, a piece of clipboard text or anything else visible on a model-driven desktop may come from a page, document or message that is trying to manipulate the session. Check such data before your code runs it, saves it as trusted or passes it along, and never do any of those three unchecked. This practice, treating the screen as untrusted, is one of the safety steps for drivers that subclass `BetaAbstractComputerToolset20260801`, the beta computer toolset in the Anthropic TypeScript SDK.